**Is the Compliance API call for saved Claude instructions generally available yet, and will it still show people who left us last month?**

The endpoint, `GET /v1/compliance/organizations/{org_uuid}/user_preferences`, is in beta, and only Claude Enterprise organizations can use it. Its results come from the current membership of whichever organization you put in `{org_uuid}`, so someone who has left that organization is not covered.

For current members, it returns the instructions they saved for Claude: **Instructions for Claude** from claude.ai and **Global instructions** from Cowork. Authenticate with a Compliance Access Key that has the `read:compliance_user_data` scope. Some members' instructions are withheld, so an active member can also be missing from the default list.